**Which Amazon Bedrock auth methods go through Claude Code's credential cache? All of them?**

All but one. The cache is Claude Code's in-memory copy of what the AWS default credential provider chain resolved, and it applies to four methods: a profile saved by `aws configure`, access key environment variables such as `AWS_ACCESS_KEY_ID`, an SSO profile, and AWS Management Console credentials from `aws login`. The exception is an Amazon Bedrock API key, the bearer token you export as `AWS_BEARER_TOKEN_BEDROCK`. That key doesn't use the provider chain at all, which is why the cache doesn't cover it.